**Q: In the ticket-triage skill's taxonomy, I believe SSO is an Account signal word while OAuth points to Integration. Do I have that right, and where does Billing fit?**

That matches the taxonomy of the ticket-triage skill in Anthropic's customer-support plugin. Account covers account access, permissions, settings or user management, and its signal words, the terms that hint at a category, include login, password, SSO and locked out. Integration covers issues connecting to third-party tools or APIs, with signals such as API, webhook, OAuth and sync. Billing is the category for payment, subscription, invoice or pricing issues, and its signal words include charge, refund, upgrade and downgrade.